After a conversation in which Claude explained a topic, you can review its conduct as a collaborator. Consider whether it paid attention to the exact question you asked and responded to your feedback and direction, whether its terminology suited the topic, and what effect its tone and style had on clarity. In the AI Fluency framework, taught in Claude Academy's AI Fluency Framework Foundations course, these considerations belong to Performance Discernment.